**Writing an on-call runbook for Claude Platform on AWS. How do I tell the spending-related outages apart, and what ends each one?**

Check the HTTP status, because the two monthly spending stops return different codes.

- **HTTP 429** appears when the organization reaches the spend cap attached to its usage tier. Moving to a higher tier restores access.
- **HTTP 400** appears when usage reaches a spend limit that an admin set, either for the whole organization or for a workspace. Raising or removing that limit restores access.

If nobody acts, both stops lift at the same moment: 00:00 UTC on the first day of the next month. Put both branches in the runbook, since requesting a higher tier addresses the cap while editing the limit addresses the 400 case.